**Writing perimeter rules for a project that will use EFS**

An engineer configuring a VPC Service Controls perimeter for Enterprise Frontier Safeguards (EFS), Anthropic's beta feature for Claude on Google Cloud, needs to know which identities to allow. The names can be read from the setup commands already in hand: those that link the project and those that grant access to the encryption key. The Terraform module also holds the list, in `cms-setup/accounts.tf`. These identities are the EFS service accounts, and the Anthropic account team should be consulted before setup begins.